**Where a system message may sit: legal orderings in the Claude C# SDK**

A request to the Claude Messages API has a top-level `System` value, and in the Anthropic C# SDK it can also carry system entries inside `Messages`. Such an entry is a `SystemMessageParam`, or a `BetaSystemMessageParam` in beta-path code. It introduces an instruction partway through a conversation while `System` keeps its original text.

Two conditions govern its position. The entry before it has to be a user message. The entry after it, if there is one, has to be an assistant turn.

| Order of entries | Fits the rule? |
|---|---|
| user, assistant, user, system | Yes: after a user message, and last |
| user, system, assistant, user | Yes: after a user message, assistant next |
| user, assistant, system | No: it comes after an assistant turn |
| user, system, user | No: a user message follows it |

The first row describes a typical follow-up. All three parameter types share one `List<MessageParam>`, and the additions run assistant, user, system:

```csharp
List<MessageParam> messages = [new UserMessageParam { Content = "Summarize chapter one." }];
var first = await client.Messages.Create(new MessageCreateParams
{
    Model = "claude-opus-5-6", MaxTokens = 1024, System = "You are an editor.", Messages = messages,
});

messages.Add(new AssistantMessageParam { Content = first.Content.Select(b => new ContentBlockParam(b.Json)).ToList() });
messages.Add(new UserMessageParam { Content = "Now summarize chapter two." });
messages.Add(new SystemMessageParam { Content = "From now on, use bullet points." });
```

The assistant line turns Claude's reply into history. Each response block is rebuilt as a `ContentBlockParam` from its `Json` property, and `Select` and `ToList` require `using System.Linq`. The second request sends `messages` with `System = "You are an editor."` again.